**The npm URL of an MCP server's package**

A package's npm URL, such as https://www.npmjs.com/package/@my-username/mcp-weather-server, is the place to verify that the package of a Model Context Protocol (MCP) server has been published. Visiting it is a useful check after running `npm publish --access public` and before publishing the server to the MCP Registry, currently in preview, since the Registry hosts only metadata and the package must already be on npm.